Telling a branch push from a pull request or a deployment matters when deciding which GitHub Actions runs may call the Claude API through Workload Identity Federation. Runs for pull requests are identified as `repo:<owner>/<repo>:pull_request`, deployments gated by an environment as `repo:<owner>/<repo>:environment:<name>`, and branch pushes as `repo:<owner>/<repo>:ref:refs/heads/<branch>`. Each of these strings combines the repository with what triggered the run, and GitHub places it in the identity token's `sub` claim.